**Preventing an endless tool loop**

If a client keeps running tools for as long as Claude keeps requesting them, nothing guarantees that a query ever finishes. A Model Context Protocol (MCP) client with this kind of loop should set an upper bound on the number of rounds per query. The Ruby client in the "Build an MCP client" tutorial loops only up to a fixed count and then stops, and it stores that count in a constant named `MAX_TOOL_TURNS`.